A reply from Claude does not by itself prove that Workload Identity Federation is working for an Idira Secure Workload Access workload. If the call succeeds but the Authentication events tab in the Claude Console, which lists token exchanges, has no entry for it, the Anthropic SDK picked up a different credential. Remove the competing credentials from the workload's environment and retry: the two variables to unset are `ANTHROPIC_API_KEY` and `ANTHROPIC_AUTH_TOKEN`.